Before pitching a cross-country story on nutrition, a data journalist needs to know whether one data collection covers enough of the world to support comparisons. The Demographic and Health Surveys listing on the Claude marketplace states the scale of the program behind it. According to that listing, The Demographic and Health Surveys (DHS) Program spans more than 90 countries and 450+ nationally representative household surveys, and those surveys concern population, health, and nutrition. The journalist can reach this body of data through the listing's MCP, which lets AI tools query the DHS Program's public aggregate-indicator API. To see which countries and surveys are covered, the MCP offers tools named `list_dhs_countries` and `list_dhs_surveys`. The figures of more than 90 countries and 450+ surveys are the listing's own description of the program.